**Q: The Claude Code extension in VS Code keeps adding whatever file I have open to my messages. How do I stop that? And can I still send a highlighted snippet?**

Turn off the Attach Open File setting. It was added to the VS Code extension in Claude Code 2.1.271 on September 14, 2026. With the setting off, the open file stopped being added to your messages.

Highlighted snippets were unaffected: selected text was still attached even with Attach Open File turned off. That answers your second question, and it is also the limit of the setting. It covered the open file only, so switching it off did not keep a selection out of a message.